To see every file held in the Claude Files API from Python, no pagination code is required. A plain `for` loop over the list result reaches all pages, because the SDK handles the paging as you iterate. The call to loop over is `client.files.list()`, used without a beta header on SDK version 0.124.0 or newer. Amazon Bedrock and Google Vertex AI do not provide the Files API.

```python
import anthropic

client = anthropic.Anthropic()

for f in client.files.list():
    print(f"{f.id}: {f.filename} ({f.size_bytes} bytes)")
```